A "cost of next message" preview runs low in a dashboard built by a company that sells Claude API access to screenwriting studios. The actual Messages requests carry each studio's label, but the call that measures prompt size doesn't.

Each studio has a `passthrough` user profile, the type meant for a company that buys API access from you, identified by a `uprof_` ID. If a conversation switches between that ID and another ID, or no ID, token counting can leave out the earlier thinking blocks, which hold the model's prior reasoning. A count sent without the ID is such a switch.

The fix is to send the studio's ID on token counting requests too, in the same header that Messages requests use:

```text
anthropic-user-profile-id: uprof_011CZkZCu8hGbp5mYRQgUmz9
```

Setting the header in the shared API client wrapper covers both kinds of request.